**Q: Am I right that the session name I pass when joining a Zoom Video SDK session has to line up with something inside my token?**

That's correct. In the web Zoom Video SDK, a session is joined with `await client.join(topic, signature, userName, password)`, and the `topic`, which is the session name, must match the `tpc` value in the JWT. The Session Join Pattern example in the partner-built Zoom plugin for Claude documents the remaining parameters too: `signature` is the Video SDK JWT obtained from the server, `userName` is the display name, and `password` is an optional session password. The example's wrapper function defaults the password to an empty string, so callers can omit it.

```javascript
async function joinSession(topic, signature, userName, password = '') {
  await client.join(topic, signature, userName, password);
  // ...
}
```